The Query Routing Playbook in the partner-built Zoom plugin for Claude works through one example query: "Build a Linux bot that joins meetings, auto-creates meetings, streams transcript, and tracks lifecycle events." Its recommended chain has six skills, in this order: `zoom-general`, `zoom-oauth`, `zoom-rest-api`, `zoom-meeting-sdk`, `zoom-rtms` and `zoom-webhooks`. The playbook explains four of them: `zoom-rest-api` is for meeting provisioning, `zoom-meeting-sdk` for runtime join/control, `zoom-rtms` for the live transcript/media stream, and `zoom-webhooks` for lifecycle notifications.